**My key has the right scope, members have definitely asked for this connector, and I still get a 404 like the route isn't real. Was the endpoint removed?**

Check your headers first. The Get Connector Request endpoint, `GET /v1/organizations/connector_requests/{directory_connector_id}`, requires this beta header on every request:

```
anthropic-beta: ce-connectors-2026-09-16
```

Leave it out and the Claude API returns `404`, exactly as if the endpoint did not exist, so the response looks like a missing route rather than a missing header. Add the header to each call. Keep in mind as well that the Connectors API is in beta and serves Claude Enterprise organizations only, excluding Claude Platform (Claude Console) organizations and organizations with HIPAA readiness enabled.